**Archiving leaves existing project tags in place**

Archiving a project tag key or a project tag value does not alter any project. Each project keeps the tags it had, and the Claude Admin API, where project tags are in beta, continues to return them. Sending a value that the project already has is harmless: it changes nothing and always succeeds. That holds even when the value itself, or the tag key it belongs to, has been archived.